A consulting firm's developer is building a report designer in which managers pick how to slice Claude costs. His form validation blocks a sixth selection of any kind, which frustrates managers who slice by labels such as client and office.

That check is stricter than the Usage and Cost Analytics API requires. The API allows five dimensions in `group_by`. In project reporting (beta, header `analytics-usage-cost-2026-08-24`), `claude_project_id` counts toward those five, but project tags, the key and value labels, don't. This grouping uses only two of the five:

```
group_by[]=claude_project_id
group_by[]=cost_type
group_by[]=tags.claude_project[client]
group_by[]=tags.claude_project[office]
```

The form should count tags separately, because they have their own cap. Up to 5 are allowed when `time_bucket_width` is `1d` or not set. With `1h` or `1m`, the cap is 1, and those widths aren't supported alongside another dimension such as `model`.